**Why a generic retry loop suits the status check but not the unlink**

Retrying with backoff is the remedy when a Linked billing status check, `GET /v1/user_profiles/{id}`, fails with `503`. The same loop has limits for an unlink in this Claude Platform OAuth beta, because the failed call may have ended just part of the connections. A repeat within a day also ends connections that the customer created afterward. A repeat after a day can return `200` with an empty list while leftovers keep OAuth tokens or billing access. For a `503` from `POST /v1/user_profiles/{id}/unlink`, one revocation request per previously stored `connection_id` ends what remains.